**Q: How do I get the Claude Agent SDK cookbook project onto my machine, and does each notebook need its own environment?**

Clone Anthropic's claude-cookbooks repository, move into the `claude_agent_sdk` directory, and let uv, the tool installed in the first setup step, set up the project:

```bash
git clone https://github.com/anthropics/claude-cookbooks.git
cd claude-cookbooks/claude_agent_sdk
uv sync
```

Separate environments aren't needed. The uv environment gives you one kernel that every notebook in the directory runs on. Some notebooks are more flexible than that: if a notebook's first cell installs its own requirements, it also runs on any other kernel.